**Claude Code Q&A: what custom slash commands gained in 1.0.30**

*When could custom slash commands in Claude Code start doing more, like pulling in files or shell output?*

That came with version 1.0.30, which gave custom slash commands three abilities at once. The release note lists them as "Run bash output, @-mention files, enable thinking with thinking keywords". The first covers the shell output you asked about. The second covers files, which a command could reference through an @-mention, an `@` placed before the file's path. The third let a custom command enable thinking by including thinking keywords.